`anthropic-efs-` is a role name prefix that the bucket policy of a Claude Enterprise Frontier Safeguards (EFS) Amazon S3 bucket treats specially. The policy refuses every IAM role whose name starts with it, with one exception: roles in the same AWS account that have no path and whose names continue with the setup's 20-character digest and a hyphen. If one of your roles needs the bucket, such as the one running Terraform, keep the prefix out of both its name and its path.